**Create Invite (Anthropic beta organization API)**

Create Invite is the operation in Anthropic's beta organization API that invites a user to join the organization by email. It uses the HTTP method `POST` on the base path of the Invites endpoints, and that path contains no `{invite_id}` segment. The same path, called with `GET` instead, performs a different operation, List Invites.

```
POST /v1/organizations/invites
```